**Q: We run the Claude Agent SDK on a dozen machines with the `claude_code` preset and exactly the same `append` string. I assumed they would all hit the same prompt cache entry, but they don't. Why?**

Matching preset and `append` text is not enough by default. The `claude_code` preset, which is the system prompt that the Claude Code CLI uses, writes the session's auto memory location into the system prompt, and it places that location before your `append` text. When two sessions have different auto memory locations, their system prompts differ, so they can't share a prompt cache entry. To get an identical system prompt across sessions, set `excludeDynamicSections: true` (TypeScript SDK v0.2.98 or later) or `"exclude_dynamic_sections": True` (Python SDK v0.1.58 or later) on the preset object.